# Worked Example: One Meeting Through the Chronology Skill

This example follows a single meeting through `/chronology`, a skill in the litigation-legal plugin of Anthropic's claude-for-legal repository.

**The documents.** The meeting appears on three calendars, and a summary email is sent about it.

**Merging.** Step 4 of the skill, de-duplication, tells Claude to treat these four documents as evidence of one event. The result is one entry citing four sources.

**Checking the theory.** Claude next looks up the pivot fact and key facts that determine significance. Running in `--matter` mode, it reads them from `matter.md`. In `--documents` mode it would read the configuration's `## Case theory` section instead.

**A close call.** Suppose the meeting sits between 🔴 Key and 🟡 Relevant. The skill's rule for any borderline entry, including one between 🟡 and ⚪ Background, is to take the lower tag and add an inline marker:

```markdown
| Date | Event | Tag | 🔒 | Sources |
|---|---|---|---|---|
| [YYYY-MM-DD] | [what happened, one sentence] [SME VERIFY — borderline significance call] | 🟡 | | [file paths or Bates] |
```

Counsel's judgment overrides this call. The skill holds that surfacing uncertainty is more useful than confidently over-tagging.

**Where it lands.** The working chronology contains this Timeline table (🔒 is the privilege column), a Key events section, a Gaps section, a marker-discipline legend and a version record. Key events holds 🔴 entries only, each with a "Theory tie" line on why it matters, so the 🟡 meeting is not listed there.

**Witness prep.** A witness-specific chronology keeps events where the named witness is sender, recipient, attendee or subject. The meeting would appear for any attendee, helping reconstruct what that person knew when.